**`column_list` and `column` in the Notion API**

A `column_list` block in the Notion API is a container whose children are `column` blocks, and those columns hold the content blocks. Both types have the payload `{children?}`. There is a minimum at creation: a `column_list` must be created with at least 2 columns, and each column must have at least 1 child. The API reference in the notion-api skill of Anthropic's claude-tag-plugins repository states this requirement.